gap-surfacer is a reference skill that the `/gaps` skill, in Anthropic's regulatory-legal plugin (Regulatory Counsel, claude-for-legal repository), tells Claude to load before doing substantive work. It holds the details that `/gaps` relies on: the detailed tracker schema, the status-report format, the owner-notification logic ("per-send confirmation, no exceptions"), the reminder cadence, the close and risk-accept modes, and the consequential-action gate. In this plugin, consequential actions such as filing, sending and executing are gated behind explicit confirmation.